**Worked example: what one fallback costs in tokens, capacity and time**

An app sends a request to Claude Opus 5.5 on the Messages API with server-side fallback, the beta feature that has the API retry a refused request on another model. Claude Opus 5.5 declines before producing output, and a second model, shown as `FALLBACK_MODEL_ID`, answers. The response reports both attempts:

```json
"iterations": [
  {
    "type": "message",
    "model": "claude-opus-5-5",
    "input_tokens": 535,
    "output_tokens": 0,
    "cache_read_input_tokens": 0,
    "cache_creation_input_tokens": 0
  },
  {
    "type": "fallback_message",
    "model": "FALLBACK_MODEL_ID",
    "input_tokens": 412,
    "output_tokens": 264,
    "cache_read_input_tokens": 0,
    "cache_creation_input_tokens": 0
  }
]
```

**Price.** Billing goes attempt by attempt, and the model that ran an attempt sets its prices. Claude Opus 5.5's prices govern the first entry, and the fallback model's prices govern the second. A cost report that applies a single model's rates to the whole request is wrong.

**Capacity.** Rate limits divide the same way. The first attempt counts against Claude Opus 5.5's limits and the second against the fallback model's. Had that model been out of room, the app would have received the refusal, so its limits need space for the refusal volume the app expects.

**Time.** Because the refusal came before any output, the time to first byte covers the declined attempt as well.

**Settings.** If the request asked for an effort level, thinking type or fast mode that the fallback model doesn't have, that model substitutes its own default. No error announces the substitution.